**Q: Before I quote Anthropic's in-house coding results to my team: how many tasks, what decides pass or fail, and what harness was used?**

Anthropic's internal agentic-coding benchmark has 370 repository tasks. Each repository's own tests do the grading, so the tests decide whether an attempt counts as solved.

For the API figures, the harness was a plain API agent, and output was capped at 128,000 tokens. Someone may ask whether that cap depressed scores by cutting work short. For Claude Sonnet 5.5 it did not: in its runs on September 24, 2026, at `high` (its default effort) and at `medium`, the cap truncated none of its attempts. That finding is specific to those Claude Sonnet 5.5 runs.